`getAccessToken(accountId, clientId, clientSecret)` is the function that the Zoom plugin's WebSocket guide (in Anthropic's knowledge-work-plugins repository) uses to obtain a Zoom Server-to-Server OAuth token. It POSTs to `https://zoom.us/oauth/token` with the form parameters `grant_type=account_credentials` and `account_id`. The request carries `Content-Type: application/x-www-form-urlencoded` and an `Authorization: Basic` header holding the base64-encoded `clientId:clientSecret`.

```javascript
const credentials = Buffer.from(`${clientId}:${clientSecret}`).toString('base64');

const response = await axios.post(
  'https://zoom.us/oauth/token',
  new URLSearchParams({
    grant_type: 'account_credentials',
    account_id: accountId
  }),
  {
    headers: {
      'Authorization': `Basic ${credentials}`,
      'Content-Type': 'application/x-www-form-urlencoded'
    }
  }
);
```